**I maintain a Claude Code skill that uses `context: fork`. How do I make its file edits undoable with `/rewind`?**

Run the fork in the foreground by setting `background: false` on the skill:

```yaml
context: fork
background: false
```

A forked skill in the foreground edits your working tree during your own turn, so rewinding restores its edits as usual. Forked skills run in the background by default. In that mode, `/rewind` restores only the files Claude had already edited in your conversation, and the skill's edits to other files stay until you revert them with version control, such as Git. A few situations run the fork in the foreground regardless of the setting.